**Finding when an External Storage bucket was last checked**

To learn when the latest recorded check of an Anthropic External Storage bucket ran, read an RFC 3339 timestamp from the Terraform resource's status. Three of the status blocks provide it, namely `status.active`, `status.available` and `status.draining`. The value is a string and is read-only. In the Anthropic Terraform provider's `anthropic_beta_external_storage` resource, its name is `last_checked_at`.